# How to capture raw video and audio in a Zoom Meeting SDK Linux recording bot

These steps follow the recording-bot pattern in the high-level scenarios guide for Meeting SDK Linux, part of the partner-built Zoom plugin in the anthropics/knowledge-work-plugins repository. The bot must first join the meeting and start raw recording. Subscriptions to video and audio come only after that.

**1. Write a video delegate.** A delegate is a class whose callback the SDK invokes when data arrives. For video, derive from `IZoomSDKRendererDelegate` and override `onRawDataFrameReceived`. Frames come in YUV420 (I420) format, and the delegate writes the Y, U and V planes one after another. The Y plane is full size, while U and V are each half the width by half the height.

```cpp
class VideoRecorderDelegate : public IZoomSDKRendererDelegate {
    std::ofstream videoFile;

    void onRawDataFrameReceived(YUVRawDataI420* data) override {
        int width = data->GetStreamWidth();
        int height = data->GetStreamHeight();

        videoFile.write(data->GetYBuffer(), width * height);
        videoFile.write(data->GetUBuffer(), (width/2) * (height/2));
        videoFile.write(data->GetVBuffer(), (width/2) * (height/2));
    }
};
```

**2. Subscribe to a participant's video.** Create a renderer with the delegate, set the resolution to 720P, and subscribe with the participant's user ID.

```cpp
IZoomSDKRenderer* video_renderer;
createRenderer(&video_renderer, new VideoRecorderDelegate());
video_renderer->setRawDataResolution(ZoomSDKResolution_720P);
video_renderer->subscribe(user_id, RAW_DATA_TYPE_VIDEO);
```

**3. Write and register an audio delegate.** Audio has its own base class, `IZoomSDKAudioRawDataDelegate`. The mixed-audio callback writes the buffer to a file using the buffer's length, and the delegate is registered through the helper that `GetAudioRawdataHelper()` returns, with no renderer involved.

```cpp
class AudioRecorderDelegate : public IZoomSDKAudioRawDataDelegate {
    std::ofstream audioFile;

    void onMixedAudioRawDataReceived(AudioRawData* data) override {
        audioFile.write((char*)data->GetBuffer(), data->GetBufferLen());
    }
};

auto* audio_helper = GetAudioRawdataHelper();
audio_helper->subscribe(new AudioRecorderDelegate());
```